`requireCoworkFullVmSandbox` is a Claude Desktop policy key. Set to `true`, it makes Claude Code run inside the virtual machine of Cowork (local mode), where it doesn't read the computer's managed settings. Every Claude Code managed setting then stops applying to Cowork except `cleanupPeriodDays`, the task retention key that Claude Desktop reads itself. An organization that relies on Claude Code's managed settings for Cowork should leave `requireCoworkFullVmSandbox` out of the Claude Desktop policy.